**Q: How can I prove to myself that the Claude Code Bash sandbox really stops writes outside the project?**

Try a write to your home folder and watch it fail. In a terminal, change to a project folder that is not your home folder, then start Claude Code:

```bash
claude --permission-mode manual
```

Ask Claude to run the following command, and approve it when prompted:

```bash
touch ~/sandbox-probe
```

With your sandboxing policy working, the command fails even though you approved it. The message depends on the platform. Linux and WSL2 report `Read-only file system`, while macOS reports `Operation not permitted`.